Does every customer of a platform on Amazon Bedrock need a Bedrock project of their own? Projects isolate the end customers who use Enterprise Frontier Safeguards (EFS), which keeps retained Claude prompts and responses in customer-controlled storage. A customer who goes without EFS can be served with no project at all, and Amazon stores and reviews whichever of their requests are retained. What that customer does need is the record that identifies them to Anthropic: a user profile, which the platform creates without the attestation.